Timing, model choice and monitoring can be adjusted through optional settings in Anthropic's archived Long-Horizon Coding Agent Demo. Commits are pushed every 300 seconds by default, which `PUSH_INTERVAL_SECONDS` changes. The gap between screenshot captures is set by `SCREENSHOT_INTERVAL_SECONDS`, and the longest a session may last by `SESSION_DURATION_HOURS`. A different model ID is supplied through `DEFAULT_MODEL`. For OpenTelemetry (OTEL) telemetry, `CLAUDE_CODE_ENABLE_TELEMETRY` is set to `1`, and for observability in AWS Bedrock AgentCore, `AGENT_OBSERVABILITY_ENABLED` is set to `true`.